**`OTEL_LOG_TOOL_DETAILS` in Claude Code**

`OTEL_LOG_TOOL_DETAILS` is an environment variable that, when set to `1`, adds command strings, server and tool names, and tool input to the audit events Claude Code exports through OpenTelemetry.

```bash
export OTEL_LOG_TOOL_DETAILS=1
```

The added detail can hold the same sensitive content as the session itself. Enable the variable only when the collector that receives the events is approved to hold that content.